A knowledge manager at a law firm reads about a finance tool that traces every number to its filing and asks whether the same idea could work for following precedent through old rulings. Anthropic's April 30, 2026 article on Kepler says the architecture behind Kepler Finance applies wherever professionals need verifiable answers from large document collections. It offers two examples outside finance: legal teams tracing precedent across decades of case law, and healthcare providers reconciling clinical trial data against treatment protocols. In each case the article describes the same division of labor: "Claude reasons about the question and infrastructure guarantees the answer." These are examples of where the design applies; the product the article describes is Kepler Finance.